An on-call engineer opens the logs of a scheduling service and finds that a sequence of Zoom calls stopped with `Missing required scopes for getMeeting: meeting:read`. She had heard that this service tolerates missing permissions, so the hard stop surprises her.

The service uses `executeWithDegradation`, an example pattern for a developer's own backend from the authorization-patterns reference of the partner-built Zoom plugin for Claude (`anthropics/knowledge-work-plugins`). That pattern tolerates gaps only on optional steps. When the access token lacks scopes (OAuth permissions) for an operation marked `required: true`, the whole chain fails with a thrown error:

```javascript
if (op.required) {
  throw new Error(`Missing required scopes for ${op.name}: ${op.requiredScopes.join(', ')}`);
}
```

The message gives the operation's name and its `requiredScopes` joined by commas. In her log, the required `getMeeting` step needed `meeting:read`, the token did not hold it, and no later operation ran.